**Sign in with your organization** should appear on the Claude Desktop sign-in screen of any device managed for Claude for Government. If the option is missing, the agency's configuration did not reach the app. To fix it, confirm in your device management console that the configuration was delivered, check the diagnostic report from the app's Help menu, and correct whatever you find. Then fully quit Claude Desktop and reopen it.